**Can an MCP server send something into my Claude Code session without me asking first?**

*My setup has an MCP server that knows when things happen elsewhere. I assumed MCP servers only ever answer when Claude calls them. Is there any way to go the other direction?*

There is. Claude Code 2.1.80, released March 19, 2026, added the `--channels` flag, which allows MCP servers to push messages into your session. It shipped as a research preview. Two follow-ups came soon after: 2.1.81 (March 20, 2026) added a permission relay, so channel servers that declare the permission capability can forward tool approval prompts to your phone, and 2.1.83 (March 25, 2026) disabled `AskUserQuestion` and the plan-mode tools while `--channels` is active. Run `claude --version` to see which version you have.